**Q: We want Claude Agent SDK transcripts in our own backend. What is the least I have to implement, and what do the extras buy me?**

A custom `SessionStore` adapter needs two methods written against your backend: `append`, which writes transcript entries, and `load`, which reads them back for resume. Four more are optional, and each makes one feature work against the store:

| TypeScript method | Python method | What it enables |
| :- | :- | :- |
| `listSessions` | `list_sessions` | `listSessions()` |
| `listSessionSummaries` | `list_session_summaries` | Metadata for all sessions in one call |
| `delete` | `delete` | `deleteSession()` |
| `listSubkeys` | `list_subkeys` | Subagent resume |

Omissions have consequences. Without `listSessions`, `continue: true` throws. Without `delete`, deletion is a no-op. Without `listSubkeys`, a resume restores only the main transcript.